**Can each item inside a Claude Message Batch name a different end customer?** *We already attribute regular Messages calls with user profiles, and I figured batches would be per item. Token counting too?*

A batch is attributed as a whole. Message Batches requests take the `anthropic-user-profile-id` header, holding the end customer's `uprof_` user profile ID, just as Messages requests do, and the header on the batch applies to every request inside it. If work for two customers shares a batch, all of it falls under the one ID in that header. Group the work first and submit a separate batch for each end customer.

Token counting is simpler: send the same header in the same way you do for a Messages request.